**Our agent's system prompt contains a URL for it to fetch. That worked on self-hosted Claude Managed Agents 0.18.0. Why would it be refused on 0.20.0?**

Release 0.20.0 restricts the `web_fetch` tool so that it retrieves only URLs that come from certain sources, and a system prompt isn't one of them. Send the URL in a user message instead. The same fix applies to any URL that reaches the agent from somewhere outside the accepted sources.

While you're changing this, review your spending on fetches too. In 0.20.0, every `web_fetch` call triggers one extra model request, and your inference provider charges you for it. An agent that fetches often will therefore cost more than it did on 0.18.0.